**Where does the system prompt go in a Claude API call?**

Use the top-level `system` parameter. In the beta Claude Messages API (`POST /v1/messages`), top-level means that `system` sits in the request body at the same level as `max_tokens` and `messages`. The `messages` parameter holds the prior conversational turns, each an object with a `role` and `content`, and the model generates the next message after them. So a request with a system prompt supplies that prompt through `system` and the `user` and `assistant` turns through `messages`.